**How to prepare a Kubernetes pod for Claude API access through WIF**

Workload Identity Federation (WIF) authenticates a pod to the Claude API using a projected service account token, a JWT signed by the cluster. The pod spec needs a volume for the token and environment variables that identify the Anthropic resources.

```yaml
apiVersion: v1
kind: Pod
metadata:
  name: inference-worker
  namespace: inference
spec:
  serviceAccountName: inference-worker
  volumes:
    - name: anthropic-token
      projected:
        sources:
          - serviceAccountToken:
              audience: https://api.anthropic.com
              expirationSeconds: 600
              path: token
  containers:
    - name: app
      image: your-registry/inference-worker:latest
      env:
        - name: ANTHROPIC_IDENTITY_TOKEN_FILE
          value: /var/run/secrets/anthropic.com/token
        - name: ANTHROPIC_FEDERATION_RULE_ID
          value: fdrl_...
        - name: ANTHROPIC_ORGANIZATION_ID
          value: 00000000-0000-0000-0000-000000000000
        - name: ANTHROPIC_SERVICE_ACCOUNT_ID
          value: svac_...
        - name: ANTHROPIC_WORKSPACE_ID
          value: wrkspc_...
      volumeMounts:
        - name: anthropic-token
          mountPath: /var/run/secrets/anthropic.com
          readOnly: true
```

1. Add the `projected` volume. Choose the audience and lifetime that your federation rule expects; the federation rule is the Anthropic resource that decides which tokens map to which Anthropic service account.
2. Mount the volume read-only. Kubernetes writes a fresh JWT there and replaces it before `expirationSeconds` runs out.
3. Point `ANTHROPIC_IDENTITY_TOKEN_FILE` at the mount path plus the file name `token`.
4. Fill in the rule ID (`fdrl_...`), the organization UUID and the Anthropic service account ID (`svac_...`). `ANTHROPIC_WORKSPACE_ID` becomes required when the rule covers multiple workspaces.

This pod's token carries `aud: ["https://api.anthropic.com"]`. Its subject combines the namespace and the Kubernetes service account name according to the pattern `system:serviceaccount:<namespace>:<service-account>`, giving `system:serviceaccount:inference:inference-worker`.